**`add_response` given empty content**

`add_response`, the Python helper that records Claude's replies in Anthropic's async tool loop tutorial for the Messages API, is a no-op for an empty response:

```python
def add_response(content: list[ContentBlock]) -> None:
    if content:
        messages.append({"role": "assistant", "content": content})
        last_results.clear()
```

No `assistant` message is appended, and `last_results`, the dict of tool results sent since the last stored response, keeps its entries. The loop carries on. Since the dict is still filled, the next call to the results helper `add_results` removes the previous results message and writes a combined one, so the history gains no second results message.